A technical lead auditing his team's MCP gateway finds a proposal document marked "Final" and plans to turn its tables into an acceptance checklist, assuming the label means nothing has moved since.

The document is SEP-2243, HTTP Header Standardization for Streamable HTTP Transport (created 2026-02-04), and it is preserved as a historical record of the design as accepted. The authoritative, up-to-date requirements for the Model Context Protocol are in the current specification at https://modelcontextprotocol.io/specification and its changelog. At least one detail already differs: the SEP's tables give the `HeaderMismatch` error code, returned when headers and request body disagree, as `-32001`, while PR #2907 reassigned it to `-32020`. He can use SEP-2243 to understand why headers like `Mcp-Method` and `Mcp-Name` exist, then draw the checklist from the current specification.